Before approving any new software, Tomás, who keeps the books for a small coffee subscription company, asks two questions: who looks after it, and whether the company already has it or must buy something extra. The operations team wants to link Claude to the account that the company holds with its fulfillment provider, ShipBob.

Both answers appear on the Claude marketplace listing for the ShipBob connector, the integration that gives Claude live access to a merchant's orders, inventory, products and shipments. On ownership, the listing reads "Built and maintained by ShipBob", so ShipBob itself is the company that makes the connector and keeps it up. On availability, it reads "Included for every ShipBob merchant."

Since the coffee company is a ShipBob merchant, the connector is included for it, and the team can add it with the listing's "Add to Claude" button.